The single agent loop kit (anthropics/single-agent-loop-kit) includes tests that run with one command and need no API key:

```bash
python3 -m unittest discover tests
```

They cover three areas: the kit's scripts, its reference loop (a small single agent loop to read and copy from), and an offline run of both versions of the support-desk example. Those versions are the one before migration, `app/`, and the one after, `single_loop/`.